**Getting the most recent Bundle Targets first**

Newest first is the order in which a Claude Tag Bundle's attached Slack channels and Slack workspaces come back from the Claude API. A developer who wants the most recently created entries can read from the start of the first page of results. The sort key is each Bundle Target's `created_at` timestamp, and the operation that applies this order is List Bundle Targets, the beta endpoint `GET /v1/organizations/claude_tag/bundles/{bundle_id}/targets`.